**Recipe: save a Skill-built grocery budget and report its size**

*You need:* the Anthropic Python SDK, a model that supports the code execution tool (here `claude-opus-5-6`), and Anthropic's `xlsx` Agent Skill, a pre-built Skill for Excel files.

*Why two APIs are involved.* The Messages API runs the Skill and tells you which files it created, giving a `file_id` for each one inside code-execution tool result blocks. To obtain the content you must go through the Files API. That rule covers PowerPoint, PDF and Word output as well as Excel.

```python
client = anthropic.Anthropic()

response = client.messages.create(
    model="claude-opus-5-6",
    max_tokens=4096,
    container={"skills": [{"type": "anthropic", "skill_id": "xlsx", "version": "latest"}]},
    messages=[{"role": "user", "content": "Create an Excel file with a weekly grocery budget"}],
    tools=[{"type": "code_execution_20250825", "name": "code_execution"}],
)

for item in response.content:
    if item.type == "bash_code_execution_tool_result":
        content_item = item.content
        if content_item.type == "bash_code_execution_result":
            for file in content_item.content:
                info = client.files.retrieve_metadata(file_id=file.file_id)
                data = client.files.download(file_id=file.file_id)
                data.write_to_file(info.filename)
                print(f"{info.filename}: {info.size_bytes} bytes")
```

*Reading the nesting.* The outer check selects items of `response.content` whose type is `bash_code_execution_tool_result`. The second check confirms that the item's `.content` is a `bash_code_execution_result`. That result has a `.content` list of its own, and every `bash_code_execution_output` block in it carries a `file_id`.

*Two calls per file.* `retrieve_metadata` returns descriptive fields: `filename`, used here as the name on disk, and `size_bytes`, the size measured in bytes. `download` returns the content, and its `write_to_file` method saves it locally.